**Two further tools in the Cashfree connector**

The Cashfree connector for Claude lists two tools that sit outside its groups for orders, payments, refunds, payment links, reports and settlements:

```
fetch_simulation
get_merchant_free_trial_credits
```

Both names appear in the Tools list on the connector's Claude marketplace page, claude.com/marketplace/plugins/cashfree, which gives the tools by name.